**Q: PHP dev here. What do I call the field that aims an interrupt at one thread in Claude Managed Agents? Examples show `session_thread_id`, but my SDK uses camelCase.**

In PHP it is `sessionThreadID`. Java spells it `sessionThreadId`, C# and Go use `SessionThreadID`, and the API field itself is `session_thread_id`. Put the target thread's ID there and send it on a `user.interrupt` event. A session thread is where one agent of a multiagent session does its work, so this stops that agent specifically.

Check that the field is actually set. An interrupt without it reaches every thread in the session that hasn't been archived, and that includes the primary thread. One exception applies to sessions with dynamic workflows: naming a workflow run's thread stops nothing. Managed Agents is in beta (header `managed-agents-2026-04-01`).